**Q: Where does the deposition-prep skill get my theory of the case? Do I have to paste it in every time?**

You don't paste it in, because the skill reads it from a file. In the litigation-legal plugin of Anthropic's claude-for-legal repository, the deposition-prep skill tells Claude to load the plugin's config file:

```
~/.claude/plugins/config/claude-for-legal/litigation-legal/CLAUDE.md
```

Claude takes two things from that file. The first is the case theory, which means the theory itself, the pivot fact (the fact the case turns on), and the key facts for and against your side. The second is the eDiscovery platform in use, which is where the witness's documents are pulled from later in the workflow.